Product shots for a handmade-jewelry marketplace are exported as squares, and the developer must choose between 1000×1000 and 1200×1200. He wants Claude's positions for clasps and stones to match the file without conversion.

The deciding number is the visual token cost, which Claude compares with the model's budget when determining whether to resize. Each side is divided by 28 and rounded up, and the results are multiplied: `⌈width / 28⌉ × ⌈height / 28⌉`. In Python:

```python
import math

def count_image_tokens(width: int, height: int) -> int:
    return math.ceil(width / 28) * math.ceil(height / 28)
```

The smaller export costs 36 × 36 = 1,296 tokens, inside the 1,568-token budget of a standard-tier model on the Claude API. The larger costs 43 × 43 = 1,849, which gets resized on that tier but fits the high-resolution tier's 4,784. Both also stay under either tier's edge limit.